**What stays the same when leaving the legacy Claude Enterprise reports**

An integration moving from the Claude Enterprise usage and cost reports to the beta Usage and Cost Analytics API keeps its existing key and organization-level rate limit. Its date limits are unchanged: the same earliest date, a lookback of 456 days and a span of 31 days. Cursor rules, `data_refreshed_at`, metric and amount fields and the `actor` fields for users are retained too. Filters and dimensions keep their names and values, with two exceptions, `user_ids[]` and the product value for Claude Tag. Exactly one header gets added to each request: `anthropic-beta: analytics-usage-cost-2026-08-24`.